An empty variable is puzzling a developer at a museum audio-guide company. His launch script sees a session ID but no base URL for the API. The script belongs to the spawn-script setup of Claude Managed Agents (beta), in which a poller on the host claims work and calls the script to start a self-hosted sandbox per session:

```bash
ant beta:worker poll --on-work ./spawn.sh
```

The poller sets four variables for the script: `ANTHROPIC_WORK_ID`, `ANTHROPIC_ENVIRONMENT_ID`, `ANTHROPIC_SESSION_ID`, and `ANTHROPIC_ENVIRONMENT_KEY`. `ANTHROPIC_BASE_URL` isn't among them. It reaches the script only when it was set on the poller's host, so that is where the developer sets it if the sandboxes need it.

Receiving `ANTHROPIC_ENVIRONMENT_KEY` is no reason to forward it. The key gives access to every session in the environment, so it stays out of the sandbox.